# Questions and answers: talking to the claude-cookbooks research agent over HTTP

Anthropic's claude-cookbooks repository provides a Tier 1 Local Docker setup for its Claude Agent SDK research agent. The answers below concern its hybrid mode, the path that runs a server and persists sessions.

**Which port does the server use, and how is it checked?**
It listens on port 8000. A request to the health endpoint serves as the liveness check, and the interface contract gives the response as status 200 with `{"status": "ok"}`.

```bash
curl http://localhost:8000/health
```

**How is a message sent?**
A POST request goes to `/sessions/<session_id>/messages` with the header `Content-Type: application/json` and a body holding the `prompt`. The example in `claude_agent_sdk/hosting/docker/README.md` uses `demo-1` as the session ID:

```bash
curl -N -X POST http://localhost:8000/sessions/demo-1/messages \
  -H 'Content-Type: application/json' \
  -d '{"prompt":"What are the latest AI agent trends?"}'
```

**How does the agent remember an earlier turn?**
The session ID links the messages. The endpoint creates a session if it does not exist and resumes it if it does, so posting "Tell me more about the second one." to `demo-1` continues the conversation begun above.

**Does Tier 1 always need this server?**
No. The setup has a second path, ephemeral mode, which has no server. It takes one prompt, runs one process and exits, and it suits jobs such as batch processing or one-off analysis.

**Is this interface particular to local Docker?**
No. The `claude_agent_sdk/hosting` directory also deploys the agent on Modal and Kubernetes, and the HTTP interface is the same across all three tiers.